The proposal-builder skill in Anthropic's Small Business plugin gives Claude five things to look for in a call transcript. Direct quotes about what the customer wants go into the proposal, since customers recognize their own phrasing and it signals they were heard. Constraints mentioned in passing are cost drivers that never appear in a scope list. Who actually decides changes the timeline and the follow-up. Budget signals are remarks about money. Complaints about the last vendor mark what the proposal should quietly address.